Rewriting, in Anthropic's article on COBOL modernization, means converting COBOL code to a modern language like Java or Python. It is one of four approaches, alongside rehosting, refactoring and replacing. Anthropic describes it as the option with the highest payoff and, historically, also the highest cost and risk. The article adds that the economics of the rewrite path are what AI changes most, and it makes that path its main focus.